Before tasks can be synced or memory refreshed, Claude needs to see what is already recorded, so it begins by reading the task file `TASKS.md` and the `memory/` directory. When these are missing, the instruction is to suggest running `/productivity:start` first, the command that initializes tasks and memory. This is the first step of the `update` skill in the productivity plugin that Anthropic publishes in the GitHub repository anthropics/knowledge-work-plugins.